**When clinical-note-extract converts a record to FHIR, do I get only the code, or the extracted wording as well?**

Both are carried over. In the clinical-note-extract skill from Anthropic's anthropics/healthcare repository, a field has a `value`, which is what the extraction worker read from the note. A terminology check, run during validation, looks that value up through a connector. The optional FHIR export combines the `value` and the terminology check result into `Condition.code`, typed as a `CodeableConcept`, in this form:

```
{text: value, coding: [{system, code, display}]}
```

The extracted value fills `text`, and the `coding` entry holds the `system`, `code` and `display`.